# Four beliefs about Entra issuers on the Claude API, checked

In Anthropic's Workload Identity Federation, a federation issuer is the record that describes an identity provider whose tokens can be exchanged for Claude API access tokens. These statements concern issuers for Azure managed identities.

**"My code can ask Azure for a fresher, shorter token."** False. Azure issues managed identity tokens with as much as 24 hours between `iat` (issued at) and `exp` (expiry), caches each resource's token for that window, and offers no means of forcing an early refresh. The issuer therefore needs `max_jwt_lifetime_seconds: 86400`.

**"The Console wizard sets that value for me."** False. The **Microsoft Entra** tile of the **Connect workload** wizard creates the issuer with `7500` and has no field for changing it during creation. Finish the wizard, then raise the value on the **Issuers** tab of the Workload identity page in the Claude Console, or update the issuer through the Admin API.

**"Raising the limit costs nothing."** False. A leaked Entra token remains exchangeable for longer once the issuer accepts longer lifetimes. The response to a leak is to disable the federation rule, which is the record that matches the token's claims.

**"One issuer covers every tenant we own."** False. The issuer URL is specific to a tenant, so each federated Microsoft Entra tenant needs a record of its own. Because Entra publishes an OpenID Connect (OIDC) discovery document at that URL, each record uses discovery mode. For v2.0 tokens the finished record reads:

```json
{
  "name": "azure-prod-tenant",
  "issuer_url": "https://login.microsoftonline.com/<TENANT_ID>/v2.0",
  "jwks": { "type": "discovery" },
  "max_jwt_lifetime_seconds": 86400
}
```